**Is there a quick one-liner to work out the `ui.domain` value Claude wants for my MCP App?**

Yes. Run this Node.js command in a shell, replacing `https://example.com/mcp` with your connector's own URL:

```shell
node -e 'const yourServerUrl = "https://example.com/mcp"; console.log(require("crypto").createHash("sha256").update(yourServerUrl).digest("hex").slice(0,32) + ".claudemcpcontent.com")'
```

It hashes the URL with SHA-256, keeps the first 32 hex characters, and appends `.claudemcpcontent.com`. Put the printed result in `_meta.ui.domain` on your app's resource. Use the exact URL configured for the connector in Claude, because the scheme, the path, and any trailing slash all change the hash. A local stdio server has no URL, so the command doesn't apply to it.